A wedding-planning agent begins with venue lookup functions and later needs seating-chart functions. Its developer currently starts a new chat at each stage. Mid-conversation tool changes, which alter the tool set while a conversation is under way, address this.

The feature is in beta on the Claude API, Claude Platform on AWS, Vertex AI, Microsoft Foundry and Amazon Bedrock, where it isn't offered through the InvokeModel API. The beta value depends on the form of change:

- By reference: `mid-conversation-tool-changes-2026-07-01`.
- By value or by reference: `inline-tools-2026-09-15`, on the Claude API, Claude Platform on AWS, Claude Models on Google Cloud (Anthropic managed) and Microsoft Foundry.

The models match those for mid-conversation system messages: Claude Opus 5, 5.6, 5.5 and 4.8, Fable 5, 5.1 and 5.2, Mythos 5, 5.1 and 5.2, Sonnet 5.6 and 5.5, and Haiku 5.5. Claude Sonnet 5 doesn't qualify.